**Which Microsoft Purview labels did an upload carry?**

A file that a user attaches to a chat may have Microsoft Purview sensitivity labels at the moment of upload. Anthropic's Compliance API passes that information along, with a caution: the label values originate in unsigned text within the file itself, so a client can raise an alert on them but cannot take them as proof of the file's classification. The answer comes as Found, NotApplicable, Unreadable, NotChecked or null. In the Get chat messages response, it appears on each uploaded file in a message's `files` list under the name `purview_sensitivity_labels`.